**Stop reason `tool_use` as a precondition for execution**

The stop reason `tool_use` is one of two conditions for running strict tool calls (`strict: true`) received over a Claude API stream. The other is that the stream ends with `message_stop`. Both must hold before any call in the response is executed. After a different stop or an `error` event, the final call might be incomplete, and even a block that was closed is unsafe to run.